**Q: I'm writing a parser for the Claude API's Get Federation Rule response. Which main fields should I expect?**

`GET /v1/organizations/federation_rules/{federation_rule_id}` returns a `FederationRule` object whose `type` is `"federation_rule"`. Its main fields can be grouped like this:

- Identification: `id` (prefixed `fdrl_`), `name` and `description`
- Issuer: `issuer_id` and `issuer_name`
- Nested objects: `match`, `target` and `attributes`
- Token: `oauth_scope` and `token_lifetime_seconds`
- Workspaces: `workspace_id` (the legacy binding), `workspace_ids` (an array of strings) and `applies_to_all_workspaces` (a boolean)

The object also carries timestamp and actor fields such as `created_at` and `created_by_actor_id`. Fetching it requires an OAuth access token with the `org:admin` scope, and an Admin API key won't be accepted.